The owner of a small bakery chain plans to let a shift supervisor go on Friday. He has no legal training and has not yet called a lawyer, but he wants confirmation that he can go ahead.

The termination-review skill in Anthropic's employment-legal plugin withholds that confirmation for now. When the plugin's configuration lists the user's Role as Non-lawyer, the skill tells Claude to ask, "Have you reviewed this termination with an attorney?" If the answer is yes, the review proceeds. If it is no, Claude supplies a brief for him to take to an attorney.

The skill forbids a "Clear to proceed" output past this gate without an explicit yes. It does allow a marked DRAFT flagged for attorney review, so the owner can still bring a written review to his lawyer before Friday.